**Q: Two options scored 6.8 and 6.7. Who wins?**

Possibly neither, on the score alone. The trade-study-report skill in the Claude for Manufacturing plugin uses that very pair, built from inputs good to one decimal place, as a case of weighted totals sitting closer together than the scores' precision justifies. It tells Claude to say so explicitly rather than present a false winner. Its example wording: "Options B and C separate by 0.1 on a scale where the individual scores are only confident to about 0.3. That is not a distinguishable result." The example then bases the recommendation on a stated reason beyond the score, not on B's marginally higher total.